Halfway through drafting her first trading rules with Claude, Ines, a freelance translator, pauses. She has built three rough versions and run several tests on past data, and she wonders where all of this is stored and whether other people can see it.

Ines is using Keel, a Claude marketplace plugin for building and backtesting strategies for Hyperliquid crypto perpetual futures (perps). Keel's listing answers her in two sentences: "Everything you create stays in your Keel workspace. Nothing is public unless you share it."

By that statement, her three drafts remain in her own Keel workspace, and making something public depends on her own act of sharing. When she has a result that she wants a friend to see, the plugin lets her share a result by link, and its tool list includes `keel_share_create`. Until she shares something, the listing says, none of it is public.